**Fetching the text of a project document in the Claude Compliance API**

To obtain the actual text of a project document, along with other detailed information about it, a caller of the Claude Compliance API sends a `GET` request to the document's own path with no suffix after the ID:

```
GET /v1/compliance/apps/projects/documents/{document_id}
```

Each request covers the one document named by `document_id`. The API reference titles this operation "Get project document content".